**Which login provider did this person come through?**

Priya administers Claude for a company that runs two identity providers after a merger. She wants to see which one each employee still signs in with before retiring the older one.

The Compliance API answers this. A call to `GET /v1/compliance/activities`, filtered to `sso_login_succeeded`, lists successful single sign-on (SSO) logins:

```
GET /v1/compliance/activities?activity_types[]=sso_login_succeeded
```

Each activity can carry `idp_connection_id`, which identifies the identity provider connection the user signed in through. Priya's tally has to allow for gaps. The field is `null` or absent when the sign-in was not matched to one of the parent organization's identity provider connections. Activities recorded before the field was introduced also lack it. She counts those rows as "unknown" and keeps paging until `has_more` is `false`.